**Weight and size gaps for frontend typography**

A weight pairing of 400 and 600, or a 1.5x step between text sizes, is the mild contrast that the Claude Cookbook frontend aesthetics guide (October 21, 2025) steers Claude away from. The preferred values are far apart: a 100 or 200 weight against an 800 or 900 weight, and size steps of at least 3x. These numbers sit in the guide's typography-only prompt, a system-prompt addition covering fonts alone, under the heading "Use extremes."